`workflow_run.error` precedes `workflow_run.status_ended` whenever a workflow run ends in error in Claude Managed Agents (beta). The error event carries the same error that the run ends with, and the ended event comes after it. Both arrive on the session's stream, in sessions whose agent has dynamic workflows turned on, and both include `workflow_run_id`, the field that identifies the run.